Subtle anomalies in an AI agent's behavior can be missed by threshold-based approaches, which alert when a metric such as API call rate exceeds a defined limit. Catching them calls for machine learning models trained on the agent behavior that counts as normal, together with context including business cycles, user activity and time of day. In Anthropic's Zero Trust for AI agents guide, that combination is the Advanced tier of anomaly detection.